The release job that Amara set up for her team's Claude Code plugin stopped at the tagging step with exit code `1`, and no new tag appeared.

That is how `claude plugin tag` behaves when it can't tag safely: it exits `1` and prints the reason, so the job log is the place to look. Three reasons are common:

* There is no `version` in `plugin.json` or the marketplace entry.
* The tag already exists.
* The working tree is dirty, meaning that it has uncommitted changes.

If Amara has decided that the second or third condition is acceptable, `-f, --force` skips the dirty-working-tree and tag-already-exists checks:

```bash
claude plugin tag --force
```

A missing version is not among the checks that the flag skips. The tag is named `<name>--v<version>`, so she fixes that case by adding the `version`.